A freelance developer maintains a recipe assistant built on Claude. Months ago she converted the cookbook's pages into number lists with one model, and now she is considering a different model for converting the cooks' questions.

In a retrieval-augmented generation (RAG) pipeline, where relevant text is retrieved and placed in Claude's prompt, the user's query goes through the same embedding model that processed the document chunks. An embedding is the list of numbers that the model produces for a piece of text. The query embedding is also normalized, meaning scaled to a magnitude of 1.0, before it is compared with the stored embeddings.

Claude Academy's imaginary two-number model shows the sequence: a question about a software engineering department is embedded as `[0.1, 0.89]` and normalized to `[0.112, 0.993]`. The developer should therefore send questions to the model that embedded the cookbook.